**Why does Anthropic add consumption tax for customers in Japan?**

*Anthropic is an overseas provider. Why am I paying Japanese tax to them?*

Japanese law requires it. Under Japan's Consumption Tax Act, digital service providers from overseas must tax their Japanese customers, so being based abroad does not remove the obligation. Anthropic complies with this legal requirement by levying Japanese consumption tax (JCT) of 10% on services provided to Japanese customers, effective April 1, 2026. Along with charging the tax, Anthropic has completed registration as a qualified invoice issuing business, which allows corporate customers to claim input tax credits.